Source for the `claude-api` skill lives in the Anthropic skills repository at github.com/anthropics/skills. The skill is an open-source Agent Skill that provides Claude with reference material for the Messages API and Claude Managed Agents (beta), and it can be installed in any environment that supports Agent Skills. One `npx` command installs it from the repository:

```bash
npx skills add https://github.com/anthropics/skills --skill claude-api
```